**Calling Claude on Foundry from `asyncio` code**

Python programs written with `async` and `await` can reach Foundry through a client made for them. The pattern is to define `async def main()`, build the client from an API key and a Foundry resource name, put `await` in front of `client.messages.create`, and launch everything with `asyncio.run(main())`. In the Anthropic Python SDK, the class for this job is `AsyncAnthropicFoundry`, the asynchronous counterpart of `AnthropicFoundry`.

```python
import asyncio
from anthropic import AsyncAnthropicFoundry

async def main():
    client = AsyncAnthropicFoundry(api_key="...", resource="my-resource")
    message = await client.messages.create(
        model="claude-sonnet-5-6",
        max_tokens=1024,
        messages=[{"role": "user", "content": "Hello!"}],
    )

asyncio.run(main())
```